# Style sheet: laying out a Claude prompt that works from a document

Anthropic's example prompts for reducing hallucinations (output that is factually wrong or at odds with the supplied context) share a layout that a team can adopt as house style.

**1. Enclose the material in tags.** The examples put XML-style tags such as `<report>`, `<policy>` or `<documents>` around a template variable like `{{REPORT}}`.

**2. Put the safeguards after the closing tag.** Instructions about uncertainty, extracting quotes or checking claims follow the tagged content.

**3. Supply an honest way out.** Explicit permission to admit uncertainty can drastically reduce false information. The example on an acquisition report asks Claude to focus on financial projections, integration risks and regulatory hurdles, and gives it a sentence for moments when it is unsure or the report lacks needed information: "I don't have enough information to confidently assess this."

**4. State what Claude may rely on.** Telling Claude outright to use only the provided documents and not its general knowledge is called external knowledge restriction. A quote-based prompt can narrow the permitted material further, to the extracted quotes alone.

Anthropic's privacy policy example shows rules 1, 2 and 4 together, with a fallback sentence for the extraction step:

```text
As our Data Protection Officer, review this updated privacy policy for GDPR and CCPA compliance.
<policy>
{{POLICY}}
</policy>

1. Extract exact quotes from the policy that are most relevant to GDPR and CCPA compliance. If you can't find relevant quotes, state "No relevant quotes found."

2. Use the quotes to analyze the compliance of these policy sections, referencing the quotes by number. Only base your analysis on the extracted quotes.
```

A prompt in this style lowers the rate of hallucination, and its critical findings still need validation.